An on-call engineer wants his agent to hear about new mail as it lands instead of on a timer, and he has three separate things to watch over one local stdio connection.

Push delivery in the MCP Events extension (SEP-3415, Final, created 2026-10-05) fits, for event types that advertise it. The client opens one long-lived `events/stream` request per subscription, and the server delivers events as they occur:

```json
{
  "jsonrpc": "2.0",
  "method": "events/stream",
  "id": 1,
  "params": {
    "name": "email.received",
    "arguments": {"from": "*@anthropic.com"},
    "cursor": null
  }
}
```

Three subscriptions mean three such requests. The JSON-RPC `id` has two jobs. It enables cancellation with `notifications/cancelled`, and it is echoed in `_meta`, under `io.modelcontextprotocol/subscriptionId`, on every `notifications/events/*` message, which lets him sort concurrent streams that share stdout.